# Which cache lifetime wins when Claude Code controls disagree

Suppose `promptCacheTtl` is `1h` while `CLAUDE_CODE_PROMPT_CACHE_TTL` is `5m`: the main conversation gets five minutes, because an environment variable outranks the setting for the same request bucket (both need Claude Code v2.1.242 or later). Reading from weakest to strongest, the bucket's default loses to `ENABLE_PROMPT_CACHING_1H=1`. That flag loses to a subagent's `cacheTtl` in its `experimental` frontmatter field, which applies only to that subagent's requests and needs v2.1.248 or later. Above it comes the bucket's setting, then the bucket's environment variable. At the top is `FORCE_PROMPT_CACHING_5M=1`.